**Setting up a marketing lead to report on her team**

Jonas owns the Claude Enterprise organization at a consumer goods company. The marketing lead, Aiko, wants to track how her team is adopting Claude, and Jonas needs the exact clicks to let her do it without admin rights.

He can make her a delegate for smart reports, which show how an organization uses Claude. With smart reports turned on and Aiko on the **Custom roles** access level, the steps are:

1. Go to **Analytics > Smart reports** (claude.ai/analytics/insights) and click "Manage access." The **Who can run reports** screen opens.
2. Under **Add people**, type Aiko's name or email and pick her.
3. Find her under **People with access** and choose her groups, departments, or cost centers in the **Can run reports on** column.

Nothing is saved for Aiko until Jonas completes the third step.